**Five tools plus one for TestDino run inspection**

Inspecting automated test results in TestDino takes five named tools. Two concern runs: `list_testruns` finds the relevant run and `get_run_details` covers one specific run. Two serve deeper failure analysis, `list_testcase` and `get_testcase_details`, while `debug_testcase` supplies historical debugging context for a failing test. These five make up the tool set of `testdino-runs`, a skill in the TestDino plugin in anthropics/claude-plugins-community. Its preferred flow adds the `health` tool as an opening step when the project ID is unknown.